The address `anthropics/anthropic`, with the plural `anthropics` as its first part, is the sole official source for Anthropic's Terraform provider (beta).

```hcl
source = "anthropics/anthropic"
```

A provider published under a similar-looking name shouldn't be accepted. The risk is concrete: a Terraform provider runs with the user's credentials, so a look-alike would run with them too.